**What a gateway's `400` must say for Claude Code to drop a beta value**

To let Claude Code recover by itself from a refused `anthropic-beta` value that its beta-value retry covers, an LLM gateway has to return a `400` whose message contains that value in a form Claude Code reads. A gateway that forwards the upstream error untouched already qualifies when the message holds the API's `Unexpected value(s)` sentence listing the value for the header. A gateway can also qualify through a stable token: `capability_rejected: beta_header:` with the value after it. Either one is sufficient, though most values are only retried from v2.1.314 onward.